`"citations": {"enabled": True}` enables citations for a document that lives in the Claude Files API. The setting belongs on the `document` content block of the Messages API request, the same block whose `source` carries the file's `file_id`. In Python:

```python
document_block = {
    "type": "document",
    "source": {"type": "file", "file_id": uploaded.id},
    "citations": {"enabled": True},
}
```

`uploaded` is the object that `client.files.upload(...)` returned. The key is optional, so a block without it is still valid. Using `client.files` with no beta header requires Anthropic Python SDK 0.124.0 or later, and Amazon Bedrock and Google Vertex AI lack the Files API.